**Surely the judge does better with more context, so I pass it the agent's entire response. Any downside?**

There is one: it distorts the score. In an agentic search run on the Messages API, Claude's full response includes planning prose and search summaries, and feeding those to the grader inflates both false positives and false negatives. Grade only the final answer. The Claude Cookbook's Python agentic search harness has the agent wrap its answer in `<result>` and `</result>` tags, and its `extract_result_tag()` helper pulls out just that part:

```python
final_text = "".join(
    b.text for b in response.content if getattr(b, "type", "") == "text"
)
answer = extract_result_tag(final_text)
```

The judge model then compares the extracted text, not the whole response, against the gold answer.